**Retrospective: why our language-tutoring app got wordier on Claude Opus 5**

*Summary.* We switched the tutor from Claude Opus 4.8 to Claude Opus 5 without editing the system prompt. The prompt kept working, as expected: Claude Opus 5 performs well out of the box on existing Claude Opus 4.8 prompts. Learners did notice longer explanations, though, because Claude Opus 5's default user-facing responses run longer than those of prior Opus models. The model has a related tendency in agentic sessions, where it narrates readily, tends to announce its next step and often writes more per message than prior models.

*First attempt.* We lowered effort, assuming that replies would shrink. The effort parameter governs how much the model thinks, not how much it says, so a lower setting can cut thinking volume without reliably shortening what the learner reads.

*Fix.* Length has to be requested explicitly. We added this instruction:

```text
Keep responses focused, brief, and concise. Keep disclaimers and caveats short, and spend most of the response on the main answer. When asked to explain something, give a high-level summary unless an in-depth explanation is specifically requested.
```

Our system prompt is long, so we paired the instruction with a short reminder near its end:

```text
<tone_preference>
Keep outputs reasonably concise.
</tone_preference>
```

*Follow-up.* Our effort setting was inherited from Claude Opus 4.8, and carried-over defaults call for a new effort sweep, meaning a comparison of effort levels on our own evals. If quality holds at `low` or `medium`, we will use those levels as the primary control for token cost and response time, while the prompt handles reply length.